Samir, a marketing operations manager, has a finished Claude Plugin and wants it in the collection his engineering colleagues use. He asks the administrator whether it can simply be uploaded there.

The answer depends on the marketplace's `source` field, which the administrator can read from List Plugin Marketplaces (`GET /v1/organizations/plugin_marketplaces`). A plugin marketplace is where Plugins live, and `source` tells where they come from. The value `manual` means the Plugins are uploaded. The values `github`, `gitlab` and `public_git` mean they are synchronized from the Git repository the owner connected, and nothing can be uploaded into such a marketplace.

If the engineers' marketplace shows `"source": "gitlab"`, Samir's upload has to go to a `manual` marketplace instead. The endpoint is part of the Plugins API, available only to Claude Enterprise organizations and not to those with HIPAA readiness enabled.